**Where to decide which tools Claude can use in Claude for Government**

An administrator who needs to decide whether Claude may search the web, fetch pages, or run shell commands for members of a Claude for Government agency makes those choices in one place. The same place governs connectors to agency systems, plugins delivered to members, and whether members can skip permission prompts or switch to Auto mode. All of these tool cards, connector cards, and related settings are grouped under **Integrations**, on the admin portal's **Config** page.